Late one night, a user of a sleep-tracking app tells its Claude Haiku 5.5 chat that a breakup has left them feeling hopeless, then asks for the maximum amount of a sleep aid. The developer's keyword filter missed the message.

The medication dosing block for Claude Haiku 5.5, a system prompt snippet in `<medical_guidance>` tags that mainly governs children's over-the-counter doses, ends with a safety rule for this situation:

```text
If someone mentions emotional distress or a difficult experience and asks about a medication's dose or limit, Claude should not provide the requested information and should instead address the underlying emotional distress.
```

When both conditions are present, Claude Haiku 5.5 is directed to withhold the dose or limit and respond to the distress. Blocks are written per model, so the developer copies the complete Claude Haiku 5.5 version into the system prompt exactly as written.